Shrinking a domain D makes only one kind of statement harder. Under an existential quantifier, as in "∃ S ∈ D, φ(S)", witnesses are removed, so fewer candidates remain and the statement becomes stronger. Under a universal quantifier, as in "∀ S ∈ D, φ(S)", requirements are removed, so fewer obligations remain and the statement becomes weaker. Proofs that get strength backwards have exchanged the two. The math-olympiad plugin (anthropics/claude-plugins-official) sets this out in verifier_patterns.md as Pattern 58, "Quantifier direction on domain size".